The `daily-production-report` skill in Anthropic's Claude for Manufacturing plugin can draw each machine's OEE, availability and downtime on a schematic of the plant floor. When no floor layout is on file, Claude prints one line saying none is on file and how to set one up, and nothing else in the report changes. When the plant has no OEE thresholds, which govern the floor view's colours, the skill uses the defaults and labels them as defaults.